You can't look up or export a password after you've stored it for Claude's browser sign-ins, so keep using your password manager for your own records. The limit applies to saved logins, the beta Claude feature that lets Claude sign in to websites for you (gradual rollout, US, Pro, Max, and Ultra plans). Its purpose is narrower than a password manager's: it covers the sites you want Claude to use.